**Q: What should the PowerShell script look like for a Claude Code hook that strips markdown from displayed replies? I don't want accented characters mangled.**

Set the console encoding to UTF-8 before reading anything, which keeps non-ASCII text intact. This script is for a MessageDisplay hook, the event that can replace assistant text on screen. Save it as `.claude/hooks/plain-display.ps1` and register it as a command hook run through `powershell.exe`:

```powershell
[Console]::InputEncoding = [Console]::OutputEncoding = [Text.UTF8Encoding]::new($false)
$batch = [Console]::In.ReadToEnd() | ConvertFrom-Json
$text = $batch.delta -replace '\*\*', '' -replace '`', ''
@{
  hookSpecificOutput = @{
    hookEventName = "MessageDisplay"
    displayContent = $text
  }
} | ConvertTo-Json
```

The second line parses the batch from stdin. The third removes bold markers and backticks from `delta`, the new text. The final block emits JSON whose `displayContent` Claude Code shows in place of the original lines.